**`code_execution_20250825` in Skills requests**

`code_execution_20250825` is the type of the code execution tool, which the Claude Cookbook notebook "Claude Skills for financial applications" (October 15, 2025) adds to every Skills request. A Skills request there is a Python SDK call to `client.beta.messages.create` that lists skills, such as Excel, in `container`. The tool is declared with a type and the name `code_execution`, and the request also sends the beta `code-execution-2025-08-25`.

```python
tools=[{"type": "code_execution_20250825", "name": "code_execution"}]
```